Testing whether a key exists in the JSON tells a client nothing when it handles Security posture results from Claude Platform's Compliance API, because each field shows up in every response; the useful test is whether the value is `null`. Sorting by raw text is another habit to drop. Fractional seconds are either absent or six digits long, so fields such as `evaluated_at` need converting to time values before any comparison.